Bash sandboxing, the Claude Code feature that runs Claude's shell commands under operating system limits, works on three platforms: macOS, Linux, and WSL2. On Windows, the way to use it is to run Claude Code inside WSL2. Linux and WSL2 users install two packages before turning it on with `/sandbox`. The feature isn't limited to individual opt-in, since an organization can also require Bash sandboxing for a team.